**500 lines and 3 levels: limits on a Zoom plugin skill**

Under 500 lines is the length a skill's SKILL.md file should keep to, and material that would push it past that point moves to the `references/` folder. Three is the maximum number of directory levels, as in this path:

```
skill/references/file.md
```

Both numbers come from the skill format guidelines that contributors follow when writing for the Zoom Developer Platform Agent Skills, the partner-built Zoom plugin in the GitHub repository anthropics/knowledge-work-plugins.